Users who wanted help writing customized, high-quality prompts for a particular task gained a tool for that job on May 10, 2024. As recorded in the evaluation output of the Claude Cookbook's retrieval augmented generation (RAG) guide from July 2, 2024, the tool introduced on that date was the Prompt Generator.